**Q: Where's the control for changing models in a Claude chat?**

It's the model name shown next to the send button, which opens the model selector. Switching takes two steps:

1. Click the model name next to the send button.
2. Choose a model, or click "More models" to see additional options.

You can do this at any point in the chat, and your choice takes effect starting with Claude's next response. On the Free, Pro, and Max plans, Claude Haiku 4.5 can't be selected under "More models" as of October 29, 2026, when Claude Haiku 5.5 replaced it in chat, Claude Cowork, and Claude Design.